At an online travel agency, a developer is porting administration scripts to the TypeScript SDK. Listing members and workspaces went smoothly, but she cannot find a method for the monthly spending report, and she is unsure which environment variable should hold her credentials.

The Admin API reached the `ant` CLI and the SDKs on August 26, 2026, under `client.beta.organization`, but not every endpoint came along. At that release, usage and cost reports remained curl-only, as did the Claude Enterprise user-management and analytics endpoints. Her spending report therefore stays a curl call.

For the Admin API calls that are covered, the CLI and SDKs accept either of two credentials. An Admin API key is read from `ANTHROPIC_API_KEY`. An OAuth token with `org:admin` is read from `ANTHROPIC_AUTH_TOKEN`. She sets whichever variable matches the credential she holds.